**Do my Admin API scripts have to set headers by hand?**

*New to this. I have an Enterprise Admin API key for our claude.ai organization. Where does it go, and do I need to add a version header in my Python code?*

Put the key in the `ANTHROPIC_API_KEY` environment variable. The SDK reads it from there when you call the Claude Enterprise user-management endpoints, and so does `ant`, the command-line tool. Both attach the key and the `anthropic-version` header to each request, so your code needs no header handling:

```python
client = anthropic.Anthropic()
users = client.organization.users.list(limit=20)
```

Every Admin API request must carry the `anthropic-version` header. If you switch to cURL, send it yourself along with the key, which goes in the `x-api-key` header.